**Strict tool use in the Messages API**

A tool definition sent to Claude through the Messages API includes an `input_schema`, a JSON Schema describing the arguments of a call. Claude usually follows it, but by default nothing enforces it. A backend can therefore receive the string "2" where it expected the integer 2, or a call that lacks a required field, and reject a call that Claude itself produced. Strict tool use is the remedy.

*Mechanism.* When a tool carries `strict: true`, the API first compiles its JSON Schema into a grammar, a set of rules stating which tokens may come next at each point in the input. While Claude writes the tool call, only tokens that the grammar permits can be chosen. The technique is called grammar-constrained sampling. If `revision` is an integer and Claude has written up to `"revision":`, then `3` is available, while `"3"`, `three`, `3.0` and `null` are not.

*Definition.* Two lines make a tool strict:

```json
{
  "name": "queue_stamp_request",
  "description": "Queues a drawing set for a professional engineer's stamp.",
  "strict": true,
  "input_schema": {
    "type": "object",
    "properties": {
      "drawing_set_id": {"type": "string"},
      "revision": {"type": "integer"}
    },
    "required": ["drawing_set_id", "revision"],
    "additionalProperties": false
  }
}
```

The flag is a sibling of `name`, `description` and `input_schema`, outside the schema. The second line, `"additionalProperties": false`, forbids any field that the schema doesn't name, and strict mode demands it on every object.

*Exceptions.* As of October 2026, three situations can still yield input that doesn't match the schema: a refusal, a response cut off at `max_tokens`, and an `enum` or `const` string returned in different capitalization.